**Which URL belongs in `mcp_server_url` for a `wag` credential? And can I point it at any MCP server I like?**

Use the server's `https` URL exactly as it's declared on your Claude Managed Agents agent, for example `https://mcp.example.com/mcp`. That implies a prerequisite: you need an agent that declares the MCP server.

Not every server will do. A `wag` credential uses workload authorization grants (WAG), the request-only beta that lets an agent call an OAuth-protected MCP server as itself, and the server must support WAG. For a third-party server, confirm support in that server's documentation. If you operate the server yourself, you have to make it accept workload authorization grants.